`claude_code.code_edit_tool.decision` is a Claude Code telemetry metric that records permission decisions on code editing tools. The Claude Code ROI guide, in Anthropic's claude-code-monitoring-guide repository, uses it in pseudocode to calculate each developer's tool acceptance rate: the sum of decisions marked `decision="accept"` is divided by the count of all decisions, grouped by developer.

```
acceptanceRates = sum(claude_code.code_edit_tool.decision{decision="accept"}) by (developerId) / 
                 count(claude_code.code_edit_tool.decision) by (developerId)
```